**I want an alert when someone's Claude Code cost passes $50 in a day. Do I compare `estimated_cost.amount` against 50?**

Compare against 5000, because the Claude Code Analytics API states `estimated_cost.amount` in US cents. An amount of 113 means $1.13; divide by 100 to show dollars. The accompanying `estimated_cost.currency` is always `USD`. Each amount is an estimate for one model within one record's `model_breakdown`, so add up all models across all of that actor's records first. In Python, with `actor_records` holding one user's or API key's records for the day:

```python
cents = sum(
    m["estimated_cost"]["amount"]
    for r in actor_records
    for m in r["model_breakdown"]
)
over_limit = cents > 5000
```

The API returns daily aggregates with up to a 1-hour delay, so the alert won't be real-time.